Reasoning from an earlier turn does not have to be lost when a conversation with a tool-using Claude agent moves on. An application on Claude Platform stores the thinking blocks in Claude's responses and returns them in later requests. Outside a tool loop this step is a recommendation, and inside one it is mandatory. The benefit in later turns applies to models that keep earlier blocks, since those models draw on the earlier reasoning. For an agent that behaves this way, see the inventory agent in Anthropic's example "Build an agent that thinks across tool calls".